A marketing coordinator has ideas for an internal tool but cannot write code and worries about breaking something. Rakuten invited people in her position to take part, according to Anthropic's case study. "We asked non-engineers to use Claude Code as well," said Yusuke Kaji, General Manager of AI for Business at Rakuten. He explained that the terminal interface lets colleagues from non-technical roles contribute to coding projects without directly editing code. His safety claim carries a condition: "With appropriate context and coding guidelines, Claude Code acts as a safety guardrail." The case study says this wider pool of contributors has accelerated innovation velocity, one of Rakuten's key metrics.